**My `coordinator` block has two workers and an advisor in its `agents` list. Where does each go in `multiagent_20261001`?**

The workers move to `subagents.predefined_agents` in the same forms they had: bare ID string, agent reference or `self`. The advisor leaves the list and becomes its own `advisor` member. For Claude Managed Agents (beta, outside Amazon Bedrock), the new block in Python looks like this, with `advisor_model` holding your advisor's model:

```python
multiagent = {
    "type": "multiagent_20261001",
    "subagents": {
        "type": "enabled",
        "predefined_agents": [reviewer.id, test_writer.id],
        "inline_agents": {"type": "disabled"},
    },
    "advisor": {"type": "enabled", "model": advisor_model},
    "workflows": {
        "type": "enabled",
        "predefined_agents": [reviewer.id, test_writer.id],
        "inline_agents": {"type": "disabled"},
    },
}
```

Send it whole in one `agents.update()`. Because workflows (background runs of many agents) are enabled here, the same update must also carry a `system` prompt line saying when to start a run. Choose `workflows: {"type": "disabled"}` if cost must stay low.